Contact lists for Zoom Contact Center outbound campaigns have their own pair of classic OAuth scopes in the reference bundled with the Zoom plugin in anthropics/knowledge-work-plugins. An app that creates, updates or removes such a list is using APIs tied to `contact_center_outbound_campaign_contactlist:write:admin`. One that fetches a single list or lists the campaign contact lists is using APIs tied to `contact_center_outbound_campaign_contactlist:read:admin`.